When a company whose employees use claude.ai under Claude Enterprise wants a program to handle its members and its groups (which link members to custom roles), it calls the Admin API. Claude Platform refers to this task as user management. As with other administration from code, the program must obtain a credential before it makes those calls.